**I only changed one skill file, and I'd also like to rename the plugin. Can I upload just that file as a new version in Claude Enterprise, or put the new name in plugin.json?**

Neither fits the rules of Create Plugin Version (`POST /v1/organizations/plugins/{plugin_id}/versions`) in the Claude Plugins API.

First, the uploaded files must include the plugin's manifest, `.claude-plugin/plugin.json`. An upload holding only a skill file doesn't meet that requirement, whether you send separate `files[]` parts or a single `.zip` or `.plugin` archive.

Second, the `name` in that manifest must equal the `name` of the existing Plugin identified by `plugin_id`. A version upload with a different manifest `name` doesn't satisfy the endpoint, so leave that value as it is.